**What happens to running threads when the channel default changes?**

*We just changed our Slack channel's default model, and we've got several long conversations with Claude still going. I assumed only brand-new threads are affected, and the old ones keep what they had.*

Existing threads are affected too, with one exception. In Claude Tag (Team and Enterprise plans), a thread that's already underway moves to the channel's new default model at the next message posted in it, no matter who posts it. The exception is a thread in which someone has already had Claude switch models; that thread doesn't pick up the new default. To see what a particular thread is using, check the footer of Claude's reply, which names the model that handled it.